Channel mentions and integration discussions can show which chat tool a company works in, which is one piece of context gathered when a plugin is customized for it. The matching search names three products, "Slack" OR "Teams" OR "Discord". Both the query and the clues come from the chat entry in `search-strategies.md`, a reference file of the cowork-plugin-customizer skill that Anthropic publishes in its knowledge-work-plugins GitHub repository.